# Decision guide: where to test Enterprise Managed Auth for a Claude connector

Enterprise Managed Auth (Claude Team and Enterprise plans) lets Claude connect users to an MCP server by exchanging a signed identity assertion for an access token. The right test environment depends on the question you need answered.

| Question | Environment |
|---|---|
| Do the JWT bearer grant and metadata discovery work? | Okta's Cross App Access sandbox at xaa.dev, pointed at your authorization server; no Claude organization is involved |
| Do Claude-issued assertions work end to end? | A Team or Enterprise organization where you are an Owner or Primary Owner; SSO, a verified domain and an identity provider are all unnecessary, so test this kind first |
| Do identity provider-issued assertions work? | An organization that signs in to Claude through Okta, which can exercise both kinds |

Building the Okta-backed organization takes an Okta org from the Integrator Free Plan, then a verified domain and SSO on your Team organization. Every test user needs an address on that domain, and you sign in to Claude through SSO before testing.

The second choice is the URL. The server is added as a custom connector, and a server already in the Connectors Directory should use something other than its listing's URL, such as staging. At the listing's URL, the **Auto-connect** row stays hidden until Anthropic marks the listing or enables the feature for your organization.

An organization that doesn't own the listing can still test at that URL. It must not have the connector from the directory. Add the custom connector there, then email `mcp-review@anthropic.com` with the listing's name, whether you need a tenant ID, and the **Organization ID** from **Organization settings > Organization and access**.